**Two of the items I'm sending through Claude's Message Batches API have identical prompts. Can they share a label, since they're really the same thing?**

No. The label is the `custom_id`, which identifies one Messages request and has to be unique, so give the two items different values, such as `review-17a` and `review-17b`.

That ID is one of two parts in every batch entry. The other is `params`, an object holding the standard Messages API parameters for that request, for example `model`, `max_tokens` and `messages`. You gather all the entries into a list and pass it as the `requests` parameter when you create the batch. From there the requests are processed asynchronously, each one independently of the others.